**Getting one plugin version or its content with the TypeScript SDK**

There are two ways to work with a single version of an organization plugin in the Anthropic TypeScript SDK. Its content comes from GET /v1/organizations/plugins/{plugin_id}/versions/{version}/content as a `Response`. The version object, a `PluginVersion`, comes from the same URL without the `/content` suffix. Lead with the version rather than the plugin ID in either call, then supply the params object. The content request is `client.organization.plugins.versions.download`, and the object request is `client.organization.plugins.versions.retrieve`.

```ts
const content = await client.organization.plugins.versions.download(version, { ...params });
const details = await client.organization.plugins.versions.retrieve(version, { ...params });
```